An `exhausted` error is a `session.error` event whose `retry_status` has the type `exhausted`. In a Claude Managed Agents session with async tools (beta), one from outside a model request can delay your input. This applies when the thread is at `requires_action`, a call still waits on you, and the error comes as the server starts to run the thread again. Whatever you sent, a message or an answer to a call, stays unread until the thread gets its next input.